`allowedEnvVars` is a list that a Claude Code HTTP hook (a hook that sends an HTTP request) declares for itself. It names the environment variables whose values the hook may insert into request headers. For a header such as the one below, the hook can use the value of `HOOK_TOKEN` only if that name appears in its own `allowedEnvVars`. The `httpHookAllowedEnvVars` setting can restrict the usable variables further.

```
Authorization: Bearer $HOOK_TOKEN
```